The linking form, which a logged-in user submits to add Sign in with Claude (beta) to an account, displays that account's verified email address, and other sites must be prevented from showing it in a frame. The address lets the user see which account is about to be linked. That matters because someone can trick a browser into logging in to the wrong account, for example with an emailed sign-in link. If Claude were linked there, the user's later sign-ins would lead to that account.